Running agents on Amazon Bedrock is a separate need from making API calls to Claude there. For API calls in the Messages format, developers use the `bedrock-mantle` endpoint, known as Claude in Amazon Bedrock. A developer who asks how to run agents on the same AWS service should turn to the offering named Claude Managed Agents for Amazon Bedrock.